**A full set of zeros from one bad setting**

Some eval runners respond to a rejected config setting by retrying the call or recording a zero score, and they carry on through every case. When a round of hill-climbing a Claude-powered app changes `effort`, a tool config or a model parameter, that behavior spends the whole pass while the real error stays hidden. A visible validation error on a single case costs little by comparison. Surfacing it early is the job of the premise probe, a one-case run made before the full pass.